An engineering manager oversees a dozen code repositories and a steady flow of new hires. Reviewers are told to keep an eye out for passwords in pull requests, yet last month she stumbled on a Claude credential that had been sitting in a test folder for weeks.

Source control repositories should be checked regularly for secrets that were committed by accident, a practice called secret scanning. For teams using the Claude API, making it a regular part of the development workflow helps catch and prevent the exposure of Claude API keys, along with other sensitive information in the code. The stakes are financial, since a person who obtains and uses a Claude API key incurs charges on the owner's account. The manager should make scanning a recurring step across all twelve repositories.